The `claude_code.session.count` metric could fall for organizations using Cowork cloud sessions after Claude Code 2.1.326 (November 16, 2026). That release changed Cowork cloud sessions to hold the organization's OpenTelemetry export until the session's first turn. A session that never got a message therefore sent nothing, and this missing data was the reason the count could drop.